Eight tools come with one biology connector on the Claude marketplace. Two have names that begin with "list": `list_cell_types` and `list_cohorts`. Two mention slides: `filter_slides` and `display_slide_thumbnail`. The other four are `features_description`, `get_histomics`, `survival_analysis` and `histoplus_help`. Together they make up the tool set of Owkin, the connector for Claude that currently powers an agent named HistoPLUS.